**An outside reviewer who can't leave feedback**

Tomás, a museum curator, invited a guest scholar to review an exhibit plan he made in Claude. He gave her Commenter access, yet she reports that she can't comment. Earlier he had also set the plan to "Anyone with the link."

That setting is the cause. People invited by email to a Claude artifact (beta on Pro, Max, Ultra, Team, and Enterprise plans) with "Commenter" or "Editor" access can comment, but not on an artifact that is also shared with "Anyone with the link," and not on a sheet. Tomás can switch the artifact to "Only people invited"; the scholar keeps her access.

Her comments have other limits. She can't mention people, and she gets no email notifications about comments, so Tomás should tell her when he replies. She can't ask Claude in a comment either; only invited Editors in a doc can.